**Reading about self-hosted Claude Managed Agents, I keep seeing "the hosted service" contrasted with "your server." Are those two different products with different APIs?**

They are the same service run by different parties. "The hosted service" means the service as Anthropic runs it. "Your server" means the service as you run it, with its own database. In both cases the service is the API, the agent loop, and the storage for agents, sessions, and session history.

Both have the same API, so your own code and scripts reach your server with the SDK or the `ant` CLI, and what you learn about Managed Agents in general applies to it. There are exceptions: some features exist only on the hosted service, so check the listed differences from it.